**The three trends that block digital transformation, according to Anthropic's Code Modernization Playbook**

The Code Modernization Playbook is a guide published by Anthropic. One of its chapters begins with a gap between spending and results. Organizations have invested significantly in tools, platforms and talent for digital transformation, an effort the guide describes as spanning cloud computing to generative AI. Many IT and engineering organizations nonetheless struggle to achieve tangible return on investment (ROI). The guide names three trends that stand in the way.

The first trend is decreasing developer productivity. Here the playbook relies on McKinsey, which puts the time an average developer spends on technical debt, bad code and maintenance tasks such as debugging and refactoring at 17.3 hours each week. That time is not spent building.

Talent acquisition and retention is the second trend. Fewer technical professionals are proficient in legacy programming languages and architectures, the guide says, while young computer science graduates have learned modern languages and cloud-native architectures. Jobs that demand old languages are therefore increasingly difficult to fill.

Third comes rising technical debt and security risk. Once vendors stop issuing patches and updates for a legacy system, its vulnerabilities multiply, and each one left unpatched is a potential entry point for malicious actors. Older systems also often lack the monitoring and security controls that modern architectures provide by default.

Beneath all three trends, the playbook identifies one root cause: legacy engineering practices. Architectural decisions made decades ago, in its account, still constrain digital transformation initiatives across industries.